**Q: I'm pretty new to the idea of AI agents paying for things on their own, and I'm trying to picture where OnChainDiligence fits. What would I actually be able to find out with it?**

According to its Claude marketplace listing, OnChainDiligence helps answer three questions about autonomous-agent payments. The first is what an agent was permitted to do. The second is what an external provider claimed happened. The third is what verifiable evidence establishes afterward. The second and third are distinct questions because, as the listing says, provider claims and independently observed evidence remain explicitly separated. OnChainDiligence helps with these answers without executing the payment, holding signing keys or taking custody of funds.